A wedding photographer reviewing draft posts in chat wants previews that still load when she comes back to them after a shoot, not empty boxes reading "Show Image."

The canva-creator skill in Anthropic's small-business plugin explains where those broken boxes come from. Canva's autofill responses, returned when a template is filled through the API, include thumbnail URLs on `design.canva.ai`. According to the skill, these expire within minutes, and embedding them as markdown images produces the broken "Show Image" placeholders.

Only one type of preview URL is safe to embed: a permanent export URL, either from `export-download.canva.com` or from the `export-design` MCP tool. Those do not expire. The skill therefore has Claude use export URLs whenever it embeds a design image itself.